# Code review: one adaptive thinking allowlist for both Microsoft Foundry hosts

This Python helper decides whether a Claude model on Microsoft Foundry may receive `thinking: {"type": "adaptive"}`. That value requests adaptive thinking, where Claude determines for each request whether to think and for how long.

```python
FOUNDRY_ADAPTIVE = {
    "Claude Fable 5.2", "Claude Mythos 5.2", "Claude Fable 5.1",
    "Claude Mythos 5.1", "Claude Fable 5", "Claude Mythos 5",
    "Claude Opus 5.6", "Claude Opus 5.5", "Claude Opus 5",
    "Claude Opus 4.8", "Claude Opus 4.7", "Claude Opus 4.6",
    "Claude Sonnet 5.6", "Claude Sonnet 5.5", "Claude Sonnet 5",
    "Claude Sonnet 4.6", "Claude Haiku 5.5",
}

def supports_adaptive(model_name):
    return model_name in FOUNDRY_ADAPTIVE
```

**Comment 1: the set is correct for one host only.** These 17 names match adaptive thinking availability through the Messages API on Microsoft Foundry (hosted on Anthropic). Rename the constant so that it says which host it covers.

**Comment 2: the Azure host needs its own set.** On Microsoft Foundry (hosted on Azure), the Messages API offers adaptive thinking for seven models:

```python
FOUNDRY_AZURE_ADAPTIVE = {
    "Claude Opus 5.5", "Claude Opus 5", "Claude Opus 4.8",
    "Claude Sonnet 5.6", "Claude Sonnet 5.5", "Claude Sonnet 5",
    "Claude Haiku 5.5",
}
```

As written, the function returns `True` for ten models that appear only under the Anthropic-hosted option: the six Claude Fable and Claude Mythos models, Claude Opus 5.6, Claude Opus 4.7, Claude Opus 4.6, and Claude Sonnet 4.6. Add a host argument and choose the set from it.

**Comment 3: state the API.** Both sets describe the Messages API. Neither Foundry host lists Managed Agents for adaptive thinking, and neither does Claude Models on Google Cloud (Google managed). A docstring should say that the result tells callers nothing about Managed Agents support.